**Evidence rules in the feasibility prompt**

The feasibility prompt (00) of Anthropic's Claude Code Migration Kit sets an evidence standard for its report: "Every claim gets a file path or a count you actually gathered; everything else is labeled an assumption." When the codebase is too big to read fully, Claude is told to sample it and say what it skipped. The analysis begins with the case for leaving the current language, and that case must rest on pain instances found in this code, not on the language's reputation.